**Q: Where's the toggle to enable MCP tunnels in claude.ai? I'm the Primary Owner and can't find it.**

No such toggle exists. MCP tunnels, which let claude.ai reach private Model Context Protocol (MCP) servers as custom connectors, are switched on by Anthropic, one organization at a time. Nobody in your organization can enable them in claude.ai, whatever their role.

Two conditions apply before you ask. Your organization must be on the Claude Enterprise plan, the only plan that offers tunnels in claude.ai. Some compliance configurations also rule tunnels out, the HIPAA configuration being one example. If you're on Enterprise and your configuration allows tunnels, request access from your Anthropic account team.